**Q: I assumed `session.status_idle` means a Claude Managed Agents session is finished, so my PHP loop breaks whenever it sees one. Why does it quit while tool calls are still pending?**

Idle also covers the case where the session is waiting on you. Check the stop reason: `requires_action` means your input is needed, so the loop has to keep streaming. Break on `session.status_idle` only for other stop reasons, then close the stream. With PHP SDK 1.0.0+, where `$stream` comes from `$client->beta->sessions->events->streamStream()`:

```php
foreach ($stream as $event) {
    // handle the event; answer paused calls here
    if ($event->type === 'session.status_idle' && $event->stopReason->type !== 'requires_action') {
        break;
    }
}
$stream->close();
```

Answer each paused call when that call's own event arrives, such as an `agent.tool_use` whose `evaluatedPermission` is `'ask'`.